**Q: Energy Aspects connector for Claude: which tools?**

There are four, as shown on the plugin's Claude marketplace listing:

- `get_ea_live_posts`
- `get_insight_and_data`
- `get_publications`
- `get_timeseries_data`

The "EA Live" in the first name is the label for the firm's posts of intraday market commentary from analysts. Those posts are one of three content types that the Energy Aspects connector draws on. The other two are in-depth research publications with analysis and forecasts, and a library of quantitative timeseries covering supply, demand, inventories, flows, and prices.